Suppose a developer suggests an improvement to the Model Context Protocol (MCP) or to its preview-stage server registry at registry.modelcontextprotocol.io. The people who run the registry, along with anyone they permit, can act on the suggestion and owe the developer nothing for it. The developer was also free to stay silent, as giving feedback is optional. Both halves of this rule are found under Feedback in the Terms of Service of the official MCP Registry.